To secure continued investment in AI agents, a financial institution needs to show concrete return on investment (ROI), according to Anthropic. The measures it suggests tracking once agents run at enterprise scale are operational errors, response times and compliance scores. This advice on measuring real impact sits in the third and final roadmap phase of Anthropic's financial services guide to building autonomous AI agents.